The HubSpot integration for Claude includes four tools for marketing email and web content. The email tools are `manage_marketing_email` and `get_marketing_email_analytics`, and the web content tools are `manage_website_page` and `manage_landing_page`. Its Claude marketplace listing also says that the integration analyzes campaign performance across emails, landing pages and blog posts.